Proofreading a draft blog post about his pub-trivia app, a developer finds a line added by a co-author: "The private link between Claude and our question bank is HIPAA eligible too." The app has no use for that property, but the sentence needs checking before it is published.

The line is wrong and should be deleted. The private link is an MCP tunnel on Claude Platform, a research preview feature that connects a workspace to private Model Context Protocol (MCP) servers. Its HIPAA status is "Not eligible," and the endpoint concerned is `/v1/tunnels`. A reader whose own application must be HIPAA eligible could be misled by the claim, since MCP tunnels cannot be relied on for that eligibility. If the post mentions data handling at all, it can state accurately that the feature is eligible for neither HIPAA nor zero data retention.